**Configurations that rule out exchanging files with connected apps**

An IP allowlist, Access Transparency, customer-managed encryption keys, zero data retention, or HIPAA settings each prevent a Claude organization from sending or saving files through connectors. So does a FERPA setup, a Claude for Teachers account, or a default workspace that keeps data outside the US, and this list is not exhaustive. Allowing inference hooks makes sending unavailable. The beta feature affected by these restrictions is file transfers with connectors.